**Should I just unlink the profile and retry?**

*Claude Platform OAuth linked billing (beta) gave me `user_profile_already_linked` with "This user profile already has an active connection". My instinct is to unlink and start over. Any harm?*

Yes: unlinking stops billing that profile's customer. The message means the profile is connected to another organization, and the person might just be signed in to an account that can't approve for it. Before changing anything, ask the customer whether they want to move to a different organization.

If they want to stay, leave the connection in place. Should you still need an approval, get someone with the Admin or Billing role in the linked organization to approve using that same profile.

If they do want to move, follow the linked billing procedure for moving a customer to another organization.